`createQuote`, `createQuotePreview`, `getAllQuotes` and `getQuoteDetails` are four of the Quote tag's operations in the Zoom Commerce API, per the Zoom plugin's Commerce reference (anthropics/knowledge-work-plugins). Their endpoints, in that order:

```
POST /commerce/quote
POST /commerce/quote/preview
GET /commerce/quotes
GET /commerce/quotes/{quoteReferenceId}
```

They create a subscription quote for a Zoom Partner, preview delta quote metrics and subscriptions in a quote, get all of a partner's quotes, and get quote details by quote reference ID.